A manufacturing technician adjusted a setting on an existing machine, got better output, and submitted the change as an invention. The ip-legal invention-intake skill in Anthropic's claude-for-legal repository calls this routine optimization, tuning an existing parameter for better results, and marks it as an obviousness red flag (🔴). Three other patterns get the same mark. One is combining known elements in a predictable way, such as putting a known sensor on a known machine to measure a known thing. Another is a design choice without functional advantage: aesthetic, ergonomic or stylistic changes that do not change how the thing works. The last is "obvious to try," one of a small number of identified solutions with a reasonable expectation of success. These flags call for further investigation, and Claude is told never to conclude that an invention is obvious.